**When an organization's policy stops an MCP connection**

Claude Code declines to connect to an MCP (Model Context Protocol) server, a provider of extra tools, when one of your organization's policies blocks that server. Your administrator is the person who can say which policy applies. To check whether this is the situation, run the listing command in a terminal:

```bash
claude mcp list
```

A server stopped in this way carries the status `✘ Blocked by enterprise managed policy`.